A recruiter wants a small tool that drafts follow-up messages in her Zoom mailbox, sends them, and clears old conversations in bulk. Her engineer wonders whether the bulk cleanup requires the administrator-level permission.

The API lists show that it does not. In the classic OAuth scopes reference of the Zoom plugin for Claude (anthropics/knowledge-work-plugins), the permission scopes `mail:write` and `mail:write:admin` are associated with the same set of APIs. Both include:

- creating, sending, updating and deleting emails
- creating, updating, sending and deleting drafts
- updating and deleting threads
- batch modifying and batch deleting emails
- moving emails or threads into and out of the TRASH folder

The two scopes differ in reach. `mail:write` applies to the user's own mailbox, and `mail:write:admin` applies to all mailboxes under the account. Since the tool acts on the recruiter's mailbox alone, the engineer requests `mail:write`.